**Every Claude tool I've written needed `input_schema`. Did the bash example forget it?**

*Three years of habit tell me a tool without a schema is incomplete, so I was about to add one with `command` and `timeout` properties.*

Leave it out. User-defined tools in the Claude API need a name, a description and an `input_schema`, but the bash and text editor tools are Anthropic-defined and schema-less. Their input schemas are built into the model and cannot be modified, so a `timeout` input can't be added. The complete bash declaration is:

```json
{"type": "bash_20250124", "name": "bash"}
```

Writing your own schema under the name `"bash"` is no workaround. The API treats that as a user-defined tool, and it lacks the built-in behavior. Timeouts belong in the handler code that runs the command.